The tres-export-3rd-party-contacts skill, part of the TRES Finance plugin for Claude Code, sets four formatting guidelines for its XLSX workbook. The header row is bold on all tabs. Column widths are auto-fit for readability. USD columns are formatted as numbers through Excel number formatting, with no $ prefix in the cells. Finally, the "Contacts" tab is the first and active sheet when the file opens, because it is the one the user works in.